Doctolib's remote coding agents build on Claude workflows that had already run for more than a year at the time of Anthropic's case study. A scheduled job updates technical documentation with every code change, and automated Claude reviews run on Doctolib's main infrastructure repository. Early on, the team also used Claude Code to replace its entire legacy visual regression testing infrastructure. "We completed the migration in hours, not weeks," said Doctolib Staff Engineer Nicolas Klarman.